Someone approving a browser action for Claude needs the action's name, the URL of the page and the input of the call. Two of those three, the URL and the input, may contain text originating from the page, so escape every character outside printable ASCII in them before display. For a Python `confirm` callable in Anthropic's beta browser toolset (also available in TypeScript), one small helper named `shown()` handles it:

```python
def shown(value: object) -> str:
    return json.dumps(value, ensure_ascii=True, indent=2)

detail = shown(context.input.to_dict())
```